The Testing section of the pull request template in the GitHub repository anthropics/claude-cookbooks asks contributors to describe how they tested their changes and then to confirm two statements:

```markdown
## Testing

<!-- Describe how you tested your changes -->

- [ ] I have tested this cookbook/change locally
- [ ] All cells execute without errors
```

The first checkbox covers a local test of the cookbook or change. The second confirms that every cell runs with no errors.